**Reading a lopsided score chart**

One line climbs nicely across rounds of changes to a Claude app, and the other barely moves. If the rising line covers the cases the analyzer read (train) and the level one covers the cases it never opened (test), look at how train was chosen. Cases picked for poor baseline scores drift back toward the mean on any re-run, and an analyzer fed only pathological examples optimizes for the tail. A strong train gain with flat test is the signature of a train slice selected for low scores.